A news-monitoring agent saves the blocks of an unfinished turn but never stores the token that came with them. When it sends the conversation back, ending in a server tool call, the API rejects it with a 400 error.

The agent has enabled Resumable Messages, the Claude Platform beta with the header `resumption-2026-10-08`. The code in `error.details.error_code` is `resumption_token_required`. It appears when a request has no resumption token and `messages` ends in a server tool call, a server tool result, or an incomplete `thinking` block. On a message thread, it also appears when a continue request from a paused response has no token and empty `messages`.

Sending the token resolves it. If the agent has none, it continues without one: retry an earlier resuming request, start again, or prepare the turn and ask Claude to continue.